One to two sentences on the biggest strengths, and another one to two on the most important improvements: that is the length allowed for each at the top of the review. They follow an overall assessment of how well the content aligns with brand standards, or of its general quality. These three items form the Summary that Claude is told to write by brand-review, a skill in the marketing plugin of Anthropic's knowledge-work-plugins repository.